Before upgrading a museum's membership system to a newer version of its stack, Ingrid typed the old test results into a neat table. She now wonders why the upgrade isn't getting full marks.

In a same-stack uplift, the `modernize-verify` command of the code-modernization plugin for Claude Code requires a measured baseline. The numbers in `BASELINE.md` count only when one of these backs them: a per-test result file (JUnit or `.trx` XML), a raw runner log with a summary line, or a per-test JSON map:

```
{"<test id>": "PASS"}
```

That evidence must sit in `analysis/$system/baseline/` or be named on a `BASELINE.md` line starting with `Recorded:` or `Machine-readable:`. A hand-typed table like Ingrid's, or a file of bare counts, earns only PARTLY PROVEN. If the old results were never saved, Claude re-runs the old suite from a scratch copy of `legacy/$system` and keeps them, never writing them in by hand.